From an end-user's point of view, a more capable AI application or agent is one that can access that person's data and, when necessary, act on their behalf. Both abilities come from connecting the application to external systems. The open-source standard behind that benefit is the Model Context Protocol, abbreviated MCP.